# Runbook: create, observe and remove a hosted Claude Agent SDK agent

This runbook covers the Docker and Modal tiers of the Claude Cookbook recipe "Hosting your agent" (published May 22, 2026), which hosts a Python Claude Agent SDK research agent.

## What a Modal deploy creates

`hosting/modal/modal_app.py` starts a sandbox and attaches a volume:

```python
app = modal.App.lookup("research-agent-hosting", create_if_missing=True)
image = modal.Image.from_dockerfile("hosting/Dockerfile", context_dir=".")
auth_token = secrets.token_urlsafe(32)
sandbox = modal.Sandbox.create(
    "serve",
    app=app,
    image=image,
    secrets=[
        modal.Secret.from_name("anthropic"),
        modal.Secret.from_dict({"AGENT_AUTH_TOKEN": auth_token}),
    ],
    volumes={"/data": sessions_volume},
    encrypted_ports=[8000],
)
print(sandbox.tunnels()[8000].url)
```

`"serve"` is added to the end of the image's ENTRYPOINT, as `command:` would be in Docker Compose. `sessions_volume` is the `modal.Volume` that holds saved conversations. The printed URL is public and gated only by `auth_token`, so don't share the two together.

## While it runs

Every turn and tool call produces an OpenTelemetry span from the SDK. To collect the spans, set two environment variables in `docker-compose.yml` or `modal_app.py`. The container's HTTP server, `server.py`, stays as it is.

```bash
OTEL_EXPORTER_OTLP_ENDPOINT=http://your-collector:4317
OTEL_SERVICE_NAME=research-agent
```

During quiet periods with no callers, Modal scales the sandbox to zero.

## Removing it

On Modal, tear down explicitly so that you aren't billed for idle resources:

```bash
python hosting/modal/teardown.py
```

The script terminates the sandbox and deletes the volume named `research-agent-sessions`, which is where the deployment's sessions were stored.

On Docker, bring the Compose project down:

```bash
cd hosting/docker && docker compose down
```

Compose stops the agent container, removes it, and then removes its network.